Two friends are building a board-game rules assistant. One signed up for the Claude Console as an individual, and the other works at a design studio that has a claude.ai Team plan. They want code that reads how much Claude traffic they are allowed, and neither can get the key for it.

That data comes from the Rate Limits API, which is part of the Admin API, and neither account qualifies as it stands. The Admin API isn't available to organizations on the claude.ai Team plan. An individual Claude Console account can't create an Admin API key either. The individual account has a path forward: first set up an organization on the Organization settings page of the Claude Console, at `platform.claude.com/settings/organization`. A company that already has a Claude Console organization skips that step and can use the Admin API with that organization.